**How `instructions` is inherited in Claude Tag**

`instructions` in the Claude Tag API (beta, Claude Enterprise only) accumulates across levels. The levels, from broadest to nearest, are the organization's Slack defaults, the workspace and the channel. Every level's text is joined broadest first, with a blank line between the pieces. The nearest level doesn't override the others as it does for `enabled` or `model`. If no level sets any text, the value is `null`.